A startup founder wants to know whether anyone's patents stand in her way, and she describes her product in three words: "an AI agent." The `fto-triage` skill in the ip-legal plugin of Anthropic's claude-for-legal repository treats a description like that, or "a database," as too vague for a freedom-to-operate triage, its structured first look at potentially blocking patents. It tells Claude to push once, with this request:

> Give me the technical essence — what does the thing do, how does it do it, and what's the piece you think might be novel? Patent claims live at that level.

The founder has three things to supply: what the product does, how it does it, and which piece might be novel. The reason is in the last sentence of the request, since patent claims are written at that level of detail.